**`ant beta:agents create` with no flags at all**

`ant beta:agents create` creates an agent, a beta resource of the Claude API, and it can receive the entire definition as YAML on stdin through a heredoc:

```bash
ant beta:agents create <<'YAML'
name: Research Agent
model: claude-opus-5-6
system: |
  You are a research assistant. Cite sources for every claim.
tools:
  - type: agent_toolset_20260401
YAML
```

The body sets four fields. `system: |` begins a multiline block, `tools` is a list with one entry, and the final `YAML` line ends the input. Quoting the opening delimiter disables variable expansion, and the `ant` CLI adds the `anthropic-beta` header automatically.